**Q: Plans changed and we want our retired EFS bucket back. The IAM roles are gone, but rerunning the infrastructure code brings them back regardless of tool, doesn't it?**

It depends on how the Amazon S3 bucket was set up for Enterprise Frontier Safeguards (EFS, in beta).

With Terraform, yes: a later apply creates the roles again.

With CloudFormation, no. Deploying the template a second time doesn't restore Anthropic's access to the bucket. Contact your Anthropic account team before you select that bucket for any workspace.

Whichever tool you used, hold off on selecting the bucket until the roles are back. On Claude Platform on AWS, or with fixed role names, a save can succeed while Anthropic is unable to write to the bucket.